**Q: Lesson list for Anthropic's "Real world prompting" course?**

The course, which is part of the anthropics/courses repository on GitHub, has five lessons. Its table of contents gives them in this order:

1. Prompting recap
2. Medical prompt walkthrough
3. Prompt engineering process
4. Call summarizing prompt walkthrough
5. Customer support bot prompt walkthrough

Three of the five titles are walkthroughs: the medical prompt in second place, the call summarizing prompt in fourth, and the customer support bot prompt at the end. "Prompting recap" opens the course, and "Prompt engineering process" sits in the middle as the third lesson. Together they teach how to incorporate key prompting techniques into complex, real world prompts.